# Signature, Token and Version Failures in the Zoom Meeting SDK for Web

A web app's join attempt can fail because of its signature, its token or the SDK version it runs. The Zoom plugin's error-code reference, part of Anthropic's knowledge-work-plugins repository, gives a separate code for each.

The signature is a JWT, and error 3712, "Signature is invalid", means its verification failed. Four causes are common: an SDK Secret that doesn't match the SDK Key, the wrong signing algorithm (HS256 is required), clock skew between the server and Zoom, and an `appKey` field that is missing from the signature or incorrect.

The token is either an OBF token (an App Privilege Token) or a user's ZAK token. When it was not provided or is invalid, the SDK returns error 4013 with `meetingStatus` 3. OBF tokens expire, so the remedies are to check the expiration, verify the format and regenerate an expired token.

An outdated SDK produces error 10000, `SDK_VERSION_UNSUPPORTED`: the version is no longer supported and must be upgraded to the latest one. Error 13208, `UNABLE_JOIN_ENDED_SIMULIVE`, is a different case. It means a simulive webinar has ended and cannot be joined.

In Component View, the form of the SDK that joins through a `client` object, join failures are caught with try/catch. The error code is in `error.reason` and the description is in `error.message`.

```javascript
try {
  await client.join({
    // ... options
  });
} catch (error) {
  console.error('Join failed:', error);
  if (error.reason === 'WRONG_MEETING_PASSWORD') {
    alert('Incorrect password');
  }
}
```